A dashboard for Claude Managed Agents (beta) might show each session's spend next to its latest configuration changes. Cumulative usage totals, tracked list cost and the budget (if the session has one) all come from the snapshot in `session.usage`. Configuration changes made by an update request take effect on the next turn. When such a request altered one or more fields, just those fields are reported in `session.updated`.